**Can a user's mod approve a tool call that a deny rule blocks?**

In Claude Code's default guard configuration it can't: a `deny` rule wins over an approval from a user's mod, which is a plugin running code inside Claude Code. An administrator can reverse that precedence. After the change, a user's mod that approves tool calls gets past most, though not all, of the outcomes that otherwise hold, `deny` rules among them. The control is an option on the built-in guard, Claude Code's own policy mod, set to `true` in managed settings under `pluginConfigs` and the key `cc-plugin-sec-default@builtin`. Its name is `allowModsToOverrideDenyRules`.